A hobbyist, Noor, hosts an MCP (Model Context Protocol) server that reports tide changes and requires no login. She wants visitors' agents to hear about new readings, and one visitor asks whether the server could POST updates to his own URL.

Under SEP-3415, the MCP Events extension proposal created 2026-10-05, the answer to that visitor is no. The extension has three delivery modes: poll (`events/poll`, request/response), push (`events/stream`, a long-lived request) and webhook (`events/subscribe`, where the server POSTs signed events to an `https` callback URL). Unauthenticated servers may offer poll and push, but not webhook, which requires an authenticated principal.

For the two modes she can offer, Noor decides who may subscribe. An unauthenticated server applies whatever server-side policy it chooses, and accepting all subscriptions is a permitted choice.